Multiplayer agents have different capabilities than single-player AI. In the Claude Academy course Building Effective Human-Agent Teams, they are distinguished by an identity of their own, a memory of their own, and context that they can share across the team or with other agents. Together, these capabilities allow humans and agents to work toward a shared goal.